The Goodnotes listing in the Claude marketplace comes with three tools. They are named `draw_svg_image`, `generate_mermaid_diagram` and `create_markdown_text_document`. Each name refers to one of the input formats that the listing describes: SVG code for vector graphics, Mermaid syntax for structured diagrams, and markdown content for rich text documents.